Priya runs engineering for an online garden-supply shop. Her shopping agent can search products and fill a cart, but she has no numbers showing whether it works reliably. The `/author-commerce-evals` command of the commerce-builder Claude Code plugin, from the GitHub repository anthropics/commerce-agents, is meant for this stage: an agent with a working flow and no measurements. For a shopping or merchant agent, it builds a runner that executes test cases, the first ten cases written against her own catalog, and a replay gate that CI can use. The command supplies the order of work. The shape of each case, the kinds of scorers and the pattern for running them come from the commerce-evals skill. Priya can install the plugin with:

```bash
claude plugin marketplace add anthropics/commerce-agents
claude plugin install commerce-builder@claude-commerce-agents
```